**List External Keys on Google Cloud (Anthropic managed)**

On Google Cloud (Anthropic managed), List External Keys is served from `claude.googleapis.com`. The URL names the project from `$ANTHROPIC_GOOGLE_CLOUD_PROJECT`, continues through `locations/global/claudeOrganization/invoke`, and ends with the Claude API path `/v1/organizations/external_keys`. The bearer token in the `Authorization` header is a gcloud access token, which the command generates inline.

```bash
curl https://claude.googleapis.com/v1/projects/$ANTHROPIC_GOOGLE_CLOUD_PROJECT/locations/global/claudeOrganization/invoke/v1/organizations/external_keys \
    -H 'anthropic-version: 2026-10-21' \
    -H "Authorization: Bearer $(gcloud auth application-default print-access-token)"
```